**Q: I run a small job shop and came across Claude for Manufacturing on GitHub. What does it cover? I assume Anthropic keeps it updated and answers issues, since it's in their official repo.**

That assumption is mistaken. Claude for Manufacturing does sit in Anthropic's claude-plugins-official GitHub repository, but its README labels it a reference implementation that is not actively maintained or monitored and does not accept contributions. Issues and pull requests may not receive a response, and the project is provided as is, without warranty.

As for coverage, the plugin has twelve skills for plant work, including quoting make-to-order jobs, writing nonconformances and 8Ds, diagnosing breakdowns and reporting the morning numbers. According to the README, you describe what you need and the right skill picks it up.